**I added an `mcp_toolset` for GitHub to my Claude Managed Agents agent, but nowhere did I say where GitHub's server lives. What did I skip? (Python)**

You skipped the server declaration. Giving an agent the GitHub MCP (Model Context Protocol) tools takes two linked entries in `client.beta.agents.create`. The `mcp_servers` list declares the server's name and URL, and the `mcp_toolset` entry in `tools` refers to it through `mcp_server_name`. Both use the name `"github"` here.

```python
agent = client.beta.agents.create(
    name="GitHub Agent",
    model="claude-opus-5-6",
    mcp_servers=[{
        "type": "url",
        "name": "github",
        "url": "https://api.githubcopilot.com/mcp/",
    }],
    tools=[{"type": "mcp_toolset", "mcp_server_name": "github"}],
)
```

Neither entry holds a credential. The GitHub MCP OAuth credential comes from a vault that you attach through `vault_ids` when creating a session.